**Connecting a Slack Enterprise Grid to Claude Tag: what exists afterward**

An Enterprise Grid groups many Slack workspaces, and connecting one to Claude Tag does not make all of them visible in the Claude Tag API at once. That API, which manages Claude Tag settings for Slack channels and workspaces, is a beta (header `experimental-claude-tag-2026-10-21`) open only to Claude Enterprise organizations. Two separate ideas decide what it shows: ownership and setup.

*Ownership* comes from the connection. An organization owner makes it in claude.ai, and for as long as it stays active, the organization owns the connected workspace and the channels in it. Anything outside your ownership answers with `404`, exactly as a nonexistent channel or workspace does.

*Setup* means that Claude Tag holds a settings record. Until the record exists, a channel or workspace has no ID in the API and is absent from its lists.

For a single workspace the two coincide, because connecting it also sets it up. A Grid behaves differently: up to 200 of its workspaces are set up, and this happens shortly after the connection instead of at the same moment.

A workspace that you own but that has no record yet gets one through either of two events:

1. Claude is used in the workspace for the first time.
2. You send your first Set Up Slack Channel request for one of its channels.

No other endpoint sets up a workspace, and the API has no endpoint that removes one.

Channels need records of their own. A workspace that is set up can contain channels that the API doesn't list, and the complete channel list has to come from Slack.